A product manager at a recipe-kit company wanted her team to draft unreleased menus with Claude. A teammate had been rewriting every prompt in vague terms, assuming that whatever they sent would be used to teach future models.

The company uses Claude for Work and the Anthropic API, both of which are Anthropic commercial products. For commercial products, Anthropic does not train its models on Inputs or Outputs, meaning what the team sends to Claude and what Claude returns.

There are two exceptions. One is when the customer explicitly reports materials to Anthropic. The other is when the customer has otherwise opted in to training, for example through the Development Partner Program. The manager should check whether either applies to her company. Consumer products such as Claude Free, Pro and Max are covered separately.